# How to send a follow-up message to a Claude Code cloud session from the terminal

A cloud session is a Claude Code session that runs on cloud infrastructure, either Anthropic's or your organization's self-hosted environment. Cloud sessions are available on Pro, Max, Ultra, and Team plans, and for Enterprise users whose seat includes Claude Code. While one is running, the `claude` CLI can add a message to it.

**1. Sign in.** Run `claude auth login` on the machine you want to send from. Any machine will do, and it doesn't matter where the session executes. The CLI identifies you by your Anthropic account credentials and transmits no local session state, so the computer that started the session has no special role. The `--cloud` flag needs a claude.ai account.

**2. Get the session ID.** At claude.ai/code, hover over the session in the sidebar, open its **⋯** menu, and choose **Copy > Session ID**. IDs look like `session_...` or `cse_...`. The session's `claude.ai/code/<id>` URL is accepted in place of the bare ID, whether or not it has the scheme or query string.

**3. Send the message.**

```bash
claude -p "Also update the changelog" --cloud session_01HJKLMNOPQRSTUVWXYZ
```

One message goes into the session's queue and the command exits. It does not wait for Claude to answer.

**4. Read the confirmation.** A successful send prints three lines:

```
Sent to cloud session.
Session ID: session_01HJKLMNOPQRSTUVWXYZ
View: https://claude.ai/code/session_01HJKLMNOPQRSTUVWXYZ?from=cli&m=0
```

Claude's reply is not part of this output. Open the `View` link to see the session.